# How to pause event streams and handle user prompts in the browser SDK

The Claude Agent SDK for TypeScript has a browser bundle, `@anthropic-ai/claude-agent-sdk/browser`. These steps cover an interface that the user leaves and returns to.

**1. Close the stream without ending the query.** Version 0.3.304 added two functions to the browser SDK. `suspendSseStream(query)` closes a query's event stream, and `resumeSseStream(query)` reopens it later. The query does not end in between. In this sketch, `activeQuery` is the query that the app already started:

```typescript
import {
  suspendSseStream,
  resumeSseStream,
} from "@anthropic-ai/claude-agent-sdk/browser";

suspendSseStream(activeQuery); // the user leaves the panel
resumeSseStream(activeQuery);  // the user comes back
```

**2. Declare dialog support together with a handler.** The browser SDK's `query()` gained `supportedDialogKinds` in version 0.3.307. The list is sent on `initialize`, the request that sets up the session. If the list has any entries, `onUserDialog` is required, so supply both.

**3. Report questions that the user did not answer.** AskUserQuestion is the tool through which the agent puts questions to the user, and its answers carry `annotations` for each question. Version 0.3.312 added an `unanswered` annotation with three possible values:

- `skipped`
- `replied_in_chat`
- `dismissed`

Check before using it. Read the capabilities listed in the `system/init` message, and send `unanswered` only if `ask_user_question_unanswered_v1` is among them. When that capability is absent, leave the field out of the annotations.